With the Files API, an application on Claude Platform can upload files, download files and reference them in messages sent to Claude. File expiration is handled through `expires_in_seconds`. The Files API has a defined list of supported file types. For integrations built on `files-api-2025-04-14`, Anthropic documents migration steps, which are the path to follow when updating that code.